**Troubleshooting: a Claude Code background session "isn't responding"**

*Symptom.* You open a background session, one started with `/background` or `claude --bg`, and the attempt ends with no output. In agent view, where each background session appears as a row, the footer reads:

```text
Press enter again to restart this session — it isn't responding (its conversation is saved and resumes).
```

From a shell, `claude attach <id>` prints the cause and exits:

```text
Couldn't attach to <id> — Session isn't responding — `claude stop <id>`, then `claude attach <id>` restarts it (the conversation is saved).
```

*Cause.* The background service accepted the request to open the session, but no output arrived for about ten seconds. Claude Code takes that silence to mean that the process relaying the session's terminal can't deliver output, so it ends the attempt instead of waiting.

*Fix in agent view.* Press `Enter` again on the same row. The second press makes Claude Code stop the unresponsive process, restart the session and resume the saved conversation. Until you press it, nothing is stopped.

*Fix from the shell.* Stop the session, then attach again:

```bash
claude stop <id>
claude attach <id>
```

*Exception for shell commands.* Some rows run a shell command. Claude Code never restarts such a row for you, because restarting it would execute the command a second time. Stop the row with `Ctrl+X` in agent view or with `claude stop <id>`. If you want the command to run again, dispatch it again yourself.